**Foundry clients send `x-api-key`**

The Foundry clients in the Anthropic SDKs are the exception when the releases for Claude API version `2026-10-21` move API keys to `Authorization: Bearer`. Each of them sends its key in the `x-api-key` header:

- Python: `AnthropicFoundry`
- TypeScript: `apiKey` in `@anthropic-ai/foundry-sdk`
- C#: `AnthropicFoundryApiKeyCredentials`
- Go: `APIKey` in `foundry.ClientConfig`, or `ANTHROPIC_FOUNDRY_API_KEY`
- Java: `apiKey` on the `FoundryBackend` builder
- PHP: `Anthropic\Foundry\Client`
- Ruby: `Anthropic::FoundryClient`